`prefix_mismatch_behavior` set to `"drop_block"` belongs on certain requests in a Claude conversation where each model already has its own `system` or `tools`. The baseline is to keep sending every model its own last version. That arrangement still fails where one model runs the preserved-thinking prefix check, the test for unchanged history, on thinking blocks that another model produced. The checking model's requests are the ones that send `"drop_block"`, and the value needs `adaptive` thinking.